# Troubleshooting a Third-Party Claude Desktop Deployment After the July 2026 Updates

These entries apply to third-party (3P) deployments of Claude Desktop, where an administrator controls the app through managed configuration.

**Desktop Extensions stopped loading.**
Desktop Extensions are `.dxt` and `.mcpb` files. Version 1.19367.0 (2026-07-07) made a breaking change to their default: they no longer loaded unless the administrator opted in. Before that release they loaded by default, and only the install UI was blocked. The fix is this managed setting:

```text
isDesktopExtensionEnabled: true
```

**A managed local MCP server fails to connect the first time it runs.**
Commands such as `npx` or `uvx` may download packages at first launch, which could outlast the old 10-second startup limit. Version 1.19367.0 raised the default to 120 seconds, so check the installed version first. The same release added `startupTimeoutSec` for managed local (stdio) servers, which lets you set the timeout yourself.

**Cowork task telemetry does not arrive over gRPC.**
Support for exporting it with `otlpProtocol: grpc` came in version 1.20186.0 (2026-07-09) under two conditions: the computer runs macOS or Linux, and no network proxy is configured. Confirm both the platform and the absence of a proxy.

**The newest models cannot be used on Vertex AI with EU or US data residency.**
Version 1.21459.0 (2026-07-14) added support for the `eu` and `us` multi-region Vertex AI endpoints, which the newest models required for EU and US data residency. Update the app to that version or later, then use the multi-region endpoint that matches the residency in question.